Getting from a pull request number to a review published on GitHub takes four steps in the CI workflow that anthropics/claude-cookbooks writes out for Claude. Claude first gathers context about the pull request, then reviews the code changes, then determines the review outcome, and finally posts the review to GitHub. This sequence is laid out in `.claude/commands/review-pr-ci.md`, the definition of the `review-pr-ci` command.